When an engagement ends, Anthropic's corporate-legal plugin (claude-for-legal repository) archives its folder and never deletes it. The move is:

```
matters/<slug>/ → matters/_archived/<slug>/
```

Ahead of the move, the folder's existence is checked and a dated "Closed" entry, using the current day, is added to the matter's `history.md`. Should that matter happen to be the active one, the plugin falls back to practice-level work by changing `Active matter:` to `none — practice-level context only`. The matter-workspace skill performs these steps through `/corporate-legal:matter-workspace close <slug>`.